Revising a draft email can happen in two ways for a marketer working in Claude: by describing the change in plain language, or by editing manually in a visual editor that opens any email. The draft may be a campaign, a welcome series or a transactional email, and its preview is shown right in the conversation. Both the drafts and the visual editor come from the Migma plugin.